**The audience claim: one value configured in two places**

A JWT's audience (`aud`) names the party for which the token is intended. In Workload Identity Federation (WIF), where a pod on a self-managed Kubernetes cluster trades a cluster-signed token for an Anthropic access token to the Claude API, the audience separates tokens projected for Anthropic from the cluster's default ones.

On the Kubernetes side, the value is set on the projection:

```yaml
- serviceAccountToken:
    audience: https://api.anthropic.com
    expirationSeconds: 600
    path: token
```

The pod spec points `ANTHROPIC_IDENTITY_TOKEN_FILE` at the resulting file. Beside it go `ANTHROPIC_FEDERATION_RULE_ID`, `ANTHROPIC_ORGANIZATION_ID`, `ANTHROPIC_SERVICE_ACCOUNT_ID` and `ANTHROPIC_WORKSPACE_ID`, the last being required when the rule covers multiple workspaces.

On the Anthropic side, the federation rule (the record that says which tokens qualify) repeats the value as `"audience": "https://api.anthropic.com"` in its `match` block. The two settings should be the same, and the rule should always include the matcher.

Omitting it has a concrete cost. Every pod already carries a projected token with the cluster's default audience, and a rule with no `audience` matcher matches those tokens too. With the matcher in place, Anthropic rejects them.

An audience is not a substitute for a tight subject. A `subject_prefix` of `system:serviceaccount:*` matches all of the cluster's service accounts, which leaves a federated Anthropic token within reach of any pod. The whole `match` block should be as narrow as the use case permits.

When a tightened rule is tested and the exchange returns `401` `authentication_error` with the text `Authentication failed`, the response itself explains nothing further. The deny reason appears in the Claude Console, on the authentication history page: `https://platform.claude.com/keys/workload-identity?tab=history`.